**`CLAUDE_CODE_ENABLE_TODO_TOOLS`**

`CLAUDE_CODE_ENABLE_TODO_TOOLS` is a Claude Code variable that enables the task-tracking tools on models where they are not otherwise offered. Claude Code 2.1.268 changed those tools (TaskCreate, TaskGet, TaskUpdate, TaskList and TodoWrite) to be offered only on Claude 3.x, Opus 4.0–4.7, Sonnet 4.0–4.6 and Haiku 4.5. On any other model, set the variable to `1` to get them:

```bash
CLAUDE_CODE_ENABLE_TODO_TOOLS=1
```